During a bulk import of new staff, an IT administrator sees some meeting requests fail. One says the user can't be found though the account was created seconds ago; others fail after many calls in quick succession.

The Zoom plugin's `createMeetingForUser` example translates both cases into clear messages:

```javascript
} catch (error) {
  if (error.response?.status === 404) {
    throw new Error(`User ${userId} not found or not active`);
  }
  if (error.response?.status === 429) {
    throw new Error('Rate limit exceeded. Try again later.');
  }
  throw error;
}
```

An HTTP 404 from Zoom's create-meeting endpoint is read as the user being missing or not yet active, which explains the freshly created account. An HTTP 429 means the rate limit was exceeded and the call should be retried later. Any other error is rethrown unchanged, so his calling code must handle it.